**Q: Claude Code read my small notebooks fine, outputs included, but a big `.ipynb` just returned an error. What are the limits?**

For Jupyter notebooks, the Read tool in Claude Code returns all cells together with their outputs. It returns an error instead when the cells come to more than 256 KB, or to more than the token limit that applies to a single Read call.

On Claude Code v2.1.346 or later, Claude can respond to that error by reading a range of the notebook's cells with the `offset` and `limit` parameters. If you're on an older version, that cell-range option is the piece you're missing.

A separate cap applies to the file itself: Read refuses a notebook file over 100 MB.